Which fields can be marked required? A developer at an elevator maintenance company is typing out Python data models for the conversation pieces that the screening server receives.

Those pieces are content blocks in Inference hooks frames, sent to Claude Enterprise organizations' AI security servers. Four fields are safe from `null`: `type`, a `text` block's `text`, and a `tool_result` block's `content` and `is_error`. Others, such as `tool_name`, `file_name`, and `size_bytes`, can be `null` when the value isn't known. `tool_info` behaves differently: it appears only on a tool call frame and is left out elsewhere, never `null`.

The models also need a catch-all. A block with an unrecognized `type` is a forward-compatible addition that guarantees only `type`. A policy may inspect its other fields, but the server must not reject the request because of the unfamiliar type.